**Checking what Claude has saved about you (legacy memory)**

Anyone who wants to read what Claude has saved in memory, and who is still on the legacy memory experience, can do so from the updated Settings layout. The saved memory appears after the person opens Settings > Your Claude and chooses "Open" or "Manage" beside Claude's memory. What appears there leaves out the working notes of Claude Duet. In the updated layout, a setting called Generate memory from chat history is the marker of the legacy experience, which a small number of users still have.